# Prompt Review: A Manual-Lookup Prompt for Claude

**Submitted layout**

```text
System prompt: You answer questions about our espresso machine.

[manual, pages 1-10]
Always give temperatures in Celsius.
[manual, pages 11-20]
[last year's marketing brochure]

What is the descaling temperature? (covered on page 11)
```

**Comment 1: the required rule is in the weakest spot.** The Celsius rule appears once, halfway through. Large language models exhibit the serial position effect known from human memory research: the start of a sequence benefits from primacy (more rehearsal), the end benefits from recency (still fresh), and the middle gets neither. A constraint that absolutely must be followed should be stated early in the system prompt and restated near the end of the context.

**Comment 2: the answer is in the middle too.** When a 20-page document is pasted into a prompt, a large language model is more likely to miss a point on page 11 than one on page 1 or page 20. The descaling information sits on page 11.

**Comment 3: only one question was asked while drafting.** The author decided what to include and stopped there. Context engineering, the practice of shaping what a model receives, also requires deciding where each piece goes and what stays out. The brochure has nothing to do with descaling, and most of the manual does not either.

**Revised layout**

```text
System prompt: Always give temperatures in Celsius.
You answer questions about our espresso machine.

[manual, descaling pages only]

What is the descaling temperature?
Reminder: give temperatures in Celsius.
```

In the revision the Celsius rule occupies both edges of the context, the brochure is gone, and the descaling content is no longer surrounded by unrelated pages.